The token-request config for a classroom quiz generator has a blank audience field. The developer is tempted to fill it with the product's own domain, as he did for other integrations, while preparing to let districts pay for their own Claude usage.

He shouldn't guess. In Linked billing (beta), the back end authenticates to `auth.claude.com` with client assertions, short-lived JWTs from his identity provider, and the Claude Console supplies the audience value.

After he selects the identity provider, sets which tokens match, and clicks **Save** on the app's **Client authentication** tab, that tab displays the **Expected audience**. He copies it into the config so the provider issues assertions with exactly that value in the `aud` claim. Because the value appears after saving, the Console step comes before the config change.